Samir's editors at a trade newsletter complain that his agent team buries its conclusion under paragraphs of process notes. He needs prompts that organize delegation and put the result on top.

The Claude Cookbook notebook "Multi-agent teams under latency pressure and budgets" (Python, Messages API, default model `claude-fable-5-1`) includes two system prompts he can adapt. `LEAD_SYSTEM` tells the lead that it can work itself or spawn up to `MAX_HELPERS` helpers with `create_subagents`, collect reports with `wait_for_message`, and redirect a helper with `send_message`. It ends:

```text
Decompose the task, delegate the independent parts, check what comes back, and finish with a short final answer that states the answer on its first line.
```

`HELPER_SYSTEM` tells each helper to do exactly what its brief asks and reply with the answer first, then the key evidence. That reply reaches the lead automatically, and follow-ups from the lead are handled the same way.